An oral-history archive tells researchers they may select up to 700,000 words of interviews for one analysis. That number was chosen on an older Claude model with a 1M-token window. The archive now uses Claude Fable 5, also 1M tokens, and the developer left the cap alone.

The cap is too high. A tokenizer splits text into the tokens that a context window counts, and the current one, introduced with Claude Opus 4.7, fits fewer words into the same number of tokens. On it, 1M tokens is roughly 555k words, or 2.5M Unicode characters. Models before Claude Opus 4.7 fit about 750k words in 1M tokens.

A 700,000-word selection fell under the old estimate and exceeds the new one. The archive should lower its cap below about 555,000 words, treating that figure as approximate.